# Troubleshooting shared HR work in Claude

**You want to share a project with the People team.** A project is Claude's container for reusable files and instructions, and sharing one requires a Team or Enterprise plan. When you create it through **Projects**, **New project**, check for a **Project coordinator** switch before clicking **Create project**. If the switch is shown, it has to be off for the project to be shareable.

**A partner has the project but can't see your conversation.** This is expected. Members don't see another person's chats in a shared project until that person shares them. Files work the opposite way: members can open them, which is why pay, health, and performance details about a person don't belong there.

**The hiring manager can't open a plan you drafted.** A document in Claude Docs, the feature for sharing and editing directly in Claude, is closed to other people until you share it. Click **Share**, add the manager, and give edit access so they can edit or comment.

**A comment asks for a change that you want Claude to make.** Reply to the comment and check **Send to Claude**. Claude can then apply the edit in the doc.

**You can't save a request as a skill.** A skill is a saved set of instructions for one task. If skills are off for you, hold on to your original message and send it again next time.

**The saved `first-week-plan` skill draws on the previous hire's notes.** The skill builds from the hiring manager's notes in the project. Replace those notes for each new hire, then type `/first-week-plan` and the new details.